**Questions and answers on the Vendr plugin for Claude**

*What is the plugin called, and where is it listed?*
Its name is Vendr Software Pricing Tools, and it appears among the plugins in the Claude marketplace on claude.com.

*What does it supply?*
It supplies tools built for the Model Context Protocol (MCP), and its marketplace listing says that they are for Vendr software pricing insights.

*How many tools does the listing name?*
There are three. They are `getCustomPriceEstimate`, `getNegotiationInsights` and `searchCompaniesAndProducts`.

*Which kinds of information can a user get?*
The listing puts it this way: "Get price estimates, company information, and product catalog data." A person who wants an estimated price for software, details about a company or entries from a product catalog is therefore asking for something that the Vendr plugin's description covers.

*Does any tool concern negotiation?*
One of the three tool names refers to it, `getNegotiationInsights`. The other two names refer to a custom price estimate and to a search of companies and products.

*How does someone add Vendr Software Pricing Tools to Claude?*
The plugin's marketplace page offers a link labeled "Add to Claude," and that link opens in a new tab.